# Green, Yellow and Red in the stakeholder-update Skill

Anthropic's product-management plugin (GitHub repository anthropics/knowledge-work-plugins) includes a skill named `stakeholder-update`, which reports project health with one of three colors. Each color has a definition and a rule about when to use it.

**Green** stands for On Track. Work is progressing as planned, there are no significant risks or blockers, and the team is on course to meet its commitments and deadlines. The skill reserves Green for times when things are genuinely going well and warns against treating it as a default.

**Yellow** stands for At Risk. Either progress is slower than planned or a risk has materialized. Mitigation has begun, but its outcome is uncertain, and commitments may be missed without intervention or a scope adjustment. Yellow is meant to be used proactively, on the reasoning that a risk flagged earlier leaves more options.

**Red** stands for Off Track. The project is significantly behind plan and faces a major blocker or risk with no clear mitigation. Whereas a Yellow project may miss its commitments, a Red one will miss them unless there is significant intervention: a scope cut, added resources or a timeline extension. Red is for when help is genuinely needed, and the skill says not to wait until it is too late.

Movement between the colors follows its own rules. A project goes to Yellow at the first sign of risk, not once its owner is sure things are bad. It goes to Red when the owner's own options are exhausted and escalation is needed. A return to Green requires that the risk be genuinely resolved; a risk that is merely paused does not qualify. Every change is documented with its cause, in the form "Moved to Yellow because [reason]".